`resized_size` is reference Python code that lives in your application. It reports the width and height an image has once the Claude API has resized it for the model. When you cannot shrink an image before upload, call it with the uploaded image's dimensions and the limits of the model's resolution tier. Claude's pixel coordinates refer to that resized image, so dividing them by the result gives normalized coordinates, and multiplying those by the original size places them on the original. The defaults suit the standard tier; high-resolution-tier models need `max_edge=2576` and `max_tokens=4784`.

```python
import math


def count_image_tokens(width: int, height: int) -> int:
    return math.ceil(width / 28) * math.ceil(height / 28)


def resized_size(
    width: int,
    height: int,
    max_edge: int = 1568,
    max_tokens: int = 1568,
) -> tuple[int, int]:
    def fits(w: int, h: int) -> bool:
        return (
            math.ceil(w / 28) * 28 <= max_edge
            and math.ceil(h / 28) * 28 <= max_edge
            and count_image_tokens(w, h) <= max_tokens
        )

    if fits(width, height):
        return (width, height)
    if height > width:
        resized_h, resized_w = resized_size(height, width, max_edge, max_tokens)
        return (resized_w, resized_h)

    aspect_ratio = width / height
    lo, hi = 1, width
    while lo + 1 < hi:
        mid = (lo + hi) // 2
        if fits(mid, max(round(mid / aspect_ratio), 1)):
            lo = mid
        else:
            hi = mid
    return (lo, max(round(lo / aspect_ratio), 1))
```